Budget season finds Gabriela, an engineering operations lead, filling in next year's forecast. Her company is about to run its Claude Code cloud tasks on its own servers, and she has pencilled in lower Claude Code usage on the reasoning that the hardware is theirs.

That line should stay where it was. Sessions in a Claude Code self-hosted environment, which executes cloud sessions on infrastructure the organization operates, consume the organization's Claude Code usage the same way sessions in Anthropic-hosted environments do. Choosing one kind of environment over the other doesn't change how usage is consumed.

What self-hosting adds to her forecast is operational work: the organization builds and maintains the runner image, operates the fleet of runners that execute sessions, and controls its network. The feature is in public beta for Team and Enterprise organizations and is off by default.